**From 7 up to 18**

Ranked from narrowest to widest, the platforms start with Microsoft Foundry (hosted on Azure) at 7 models and Amazon Bedrock at 11. Claude Platform on AWS follows with 14, then Amazon Bedrock (bedrock-runtime) with 16. Microsoft Foundry (hosted on Anthropic) and Claude Models on Google Cloud (Google managed) each have 17, and the Claude API tops the ranking with 18. These figures count the models listed for background compaction, the Messages API beta that writes a summary without stopping the conversation.